**Handling a memory path conflict in code**

A program reacting to a path conflict in the beta Memories API for Claude Managed Agents memory stores should not depend on the error's `message` text. Two other fields of the `memory_path_conflict_error` are the ones to read. One is `conflicting_memory_id`. The other reports which path stopped the write, which may be the path the caller asked for or that of a memory sitting above or below it as ancestor or descendant; this field is `conflicting_path`.